**Q: My loop body just starts a VM for each Managed Agents work item and returns within a second. I figured the poller would track the session until it's really over. Does it?**

It doesn't. On the work poller for self-hosted Claude Managed Agents (beta), `auto_stop` defaults to `True` in Python, and the poller then posts a stop signal for the item as soon as your loop body finishes with it. In your design, that moment is right after the launch.

A loop that launches a sandbox and moves on should set `auto_stop` to `False` (TypeScript: `autoStop` to `false`; Go: `AutoStop` to `param.NewOpt(false)`). The duty then passes to the worker inside the sandbox, which must post the stop when the session's work ends. `ant beta:worker run` and `EnvironmentWorker`'s `handle_item()` both do that.